**Q: I'm new to this. I wrote a listener class for the Zoom Meeting SDK for Windows with just the callbacks I need, and the compiler gives me an abstract class error. What did I miss?**

Most likely some virtual methods are still unimplemented. The `zoom-meeting-sdk-windows` skill, in the partner-built Zoom plugin of Anthropic's knowledge-work-plugins repository, says that all virtual methods of an SDK interface must be implemented, and it specifically includes the WIN32-conditional methods in that rule. Implementing only the callbacks you care about is not enough. For an "Abstract class error", the skill points to its Interface Methods reference (`references/interface-methods.md`), the lookup document for required virtual methods.